**Requesting Claude API token usage for a time range**

To ask for token usage over a period, describe the period with two UTC timestamps in the format `%Y-%m-%dT%H:%M:%SZ`, sent as `starting_at` and `ending_at`. Add `bucket_width`, the size of the interval in which usage is aggregated, such as `"1d"`, and a `limit`. Send these four as query parameters to `https://api.anthropic.com/v1/organizations/usage_report/messages`, the address of the Messages Usage API. This Python snippet formats the end of a range:

```python
from datetime import datetime, time

ending_at = datetime.combine(datetime.utcnow(), time.min).strftime(
    "%Y-%m-%dT%H:%M:%SZ"
)
```